**I assumed `response.content` from `client.messages.create` was the reply string, but printing it shows objects. Should I just grab `.text` from the first one?**

That isn't safe. In the Anthropic Python SDK, `response.content` is a list of content block objects, and they come in several kinds, including `TextBlock`, `ThinkingBlock` and `ToolUseBlock`. Since a given block may not be text, look at its `.type` before you read `.text`. Loop over the list and keep the blocks whose type is `"text"`:

```python
for block in response.content:
    if block.type == "text":
        print(block.text)
```

Here `response` is the object that `client.messages.create` returned.